Chat and session tags are ignored by Usage and Cost Analytics API reports by project tag, which are in beta for Claude Enterprise organizations. These reports read only the tags set on the claude.ai project itself, so usage outside a project has no tag value even if its chat or session is tagged. The spend by project or tag page in claude.ai counts differently: its totals include chat and session tags. Including those tags in a report is a separate option.